The `broker` value of `oauth.authFlow` makes a managed MCP server in Claude Desktop on 3P run Entra sign-in through the OS identity broker, and it has prerequisites. The `managedMcpServers` entry needs `tenantId`, `clientId` and `scope`. The device must be Entra-registered, macOS needs Company Portal, and the app registration must list the broker redirect URIs. Only commercial and GCC tenants work with it; for other tenants, `tenantId` is not set. Wherever the broker is unavailable, as on Linux, the system browser handles sign-in.